A request to Claude for board-ready visuals can cover what the data file contains, which files to produce, what the audience values and how the result should look. A health nonprofit might list the programs and columns in its CSV, ask for a multi-sheet Excel dashboard plus an 8-10 slide PowerPoint deck, note that its board focuses on satisfaction, completion rates and learning outcomes, and request consulting-firm quality in professional but warm colors. Claude Academy's sample prompt for "Visualize program data" follows exactly this pattern.